# Worked example: three drafts from one MCP Governance WG Member

Suppose a member of the Model Context Protocol (MCP) Governance Working Group (WG) has three ideas and does not belong to the `modelcontextprotocol` GitHub organization.

**Draft A repairs a broken link and tidies a clumsy sentence** in the communication page. The sentence means the same afterwards, so the draft is editorial, alongside typo fixes and clarifications. WG Leads can accept it autonomously and document the rationale.

**Draft B changes a few words so that an existing rule on that page covers more people.** The edit is small, but it alters the rule's applicability. The WG keeps the editorial category deliberately narrow, and any shift in a rule's meaning, scope or applicability is substantive. For a governance doc other than the Governance document itself, the WG reaches consensus to sponsor the change, a Process SEP (a governance proposal made through MCP's SEP process) follows, and Core Maintainers vote. A brand-new governance policy would travel the same path.

**Draft C adds a tier to the contributor ladder.** This is a structural change to the ladder. It needs WG consensus to sponsor, a Process SEP and a Core Maintainer vote, and it also needs a community comment period.

**Getting the text into the repository.** The member cannot open pull requests on the specification repository, since that ability is limited to organization members. The drafts are therefore written in a fork or in a repository that the WG owns. Someone in the WG who does belong to the organization opens each pull request and names the member as its author.